Some recent Claude API model IDs end in two numbers and others end in one. Claude Opus 4.8 is `claude-opus-4-8`, with a major version of 4 and a minor version of 8. Claude Opus 5 is `claude-opus-5`, because a major-version release omits the minor segment, and Claude Sonnet 5 is `claude-sonnet-5` for the same reason. Neither shape contains a date. Both come from the dateless format that began with the Claude 4.6 generation:

```text
claude-{name}-{major}[-{minor}]
```